"Do I have to configure anything first?" is a common question from developers who have just been given Anthropic's coding agent, and the answer is no. Someone who wants a desktop app signs in to Claude Desktop and clicks into its Code tab. Someone who prefers the terminal installs the CLI, moves into any repo and types `claude`. Running `/init` a single time finishes the setup, and from then on Claude Code is ready for real tasks.